**Self-hosted runner git reads and clone filters**

Git reads without workspace trust on the Claude Code self-hosted runner changed in a breaking way in version 2.1.348 (December 15, 2026). They began skipping most of a clone's filters, with plain Git LFS as the exception that was not skipped. As a result, diffs could fail or show edits that were not real, and partial clones might need a full fetch.